**`subscribeWithView` for user video in the Zoom Video SDK for Windows**

`subscribeWithView` is the `IZoomVideoSDKCanvas` method that displays a user's video through the Canvas API of the Zoom Video SDK for Windows. In the pattern from the Zoom plugin's `video-sdk/windows` skill, the canvas comes from `user->GetVideoCanvas()`. The call takes three arguments: `videoWindow_`, which is an `HWND` (a Windows window handle), the aspect value `ZoomVideoSDKVideoAspect_PanAndScan`, and the resolution value `ZoomVideoSDKResolution_Auto`. It returns a `ZoomVideoSDKErrors` value.

```cpp
IZoomVideoSDKCanvas* canvas = user->GetVideoCanvas();
if (canvas) {
    ZoomVideoSDKErrors ret = canvas->subscribeWithView(
        videoWindow_,
        ZoomVideoSDKVideoAspect_PanAndScan,
        ZoomVideoSDKResolution_Auto
    );
}
```